The Contentsquare plugin for Claude is meant, according to its Claude marketplace listing, to let people "quickly understand everything your users are doing and why, directly from Claude." The way to use it is conversational: the listing invites users to ask Claude natural language questions about their analytics rather than describing any other query method.